Farmers rent tractors through a cooperative's Go service, and the maintainer wants Claude to quote a daily rate using code he already trusts. He needs to know how a Go function becomes something Claude can call.

The tool runner in the Claude API's Go SDK, currently in beta, runs tools when Claude calls them. Tools are built with `toolrunner.NewBetaToolFromJSONSchema`, from the package `github.com/anthropics/anthropic-sdk-go/v2/toolrunner`. It takes a name, a description and a handler, in that order:

```go
type RateInput struct {
	Machine string `json:"machine" jsonschema:"required,description=Machine type"`
}

getRate, err := toolrunner.NewBetaToolFromJSONSchema(
	"get_rate",
	"Get the daily rental rate for a machine.",
	func(ctx context.Context, input RateInput) (anthropic.BetaToolResultBlockParamContentUnion, error) {
		return anthropic.BetaToolResultBlockParamContentUnion{
			OfText: &anthropic.BetaTextBlockParam{Text: "120"},
		}, nil
	},
)
if err != nil {
	log.Fatal(err)
}
```

Two values come back, the tool and an error, and the error should be checked before `getRate` is used.